**Q: Can Claude actually click around on my computer, or does it only talk to apps through integrations?**

It can click around. The feature is called computer use, and it works in Claude Cowork and Claude Code in the Claude Desktop app (beta, Pro, Max, and Ultra plans). Once it's enabled, and Claude has no connector or tool for what you asked, Claude may go to your screen directly and click, type, and open apps the way you would. It can work in your browser, open files, and run your dev tools, and enabling it is the only setup. Treat it as a capability with real risk: there is no sandbox between Claude and your applications, so its actions land directly on your desktop, apps, and browser.